A developer of a project-management assistant wants to know whether her message-handling code invalidates the model's earlier reasoning. Her scripted test chats are greetings and one-line lookups, and the replies contain no reasoning to invalidate.

The assistant runs on Claude Fable 5.2, which has preserved thinking: the Claude API checks replayed `thinking` blocks against the conversation that produced them. A useful test capture needs assistant turns that hold thinking.

Two approaches get them. She can drive the conversations with tasks that need reasoning, such as resolving conflicting deadlines. She can also capture with `output_config.effort` raised, to `"max"` on Claude Fable 5.2:

```json
{"output_config": {"effort": "max"}}
```

Everything else in the request stays as production sends it, so that the capture exercises the real message handling.